Under a non-disclosure agreement (NDA), security reviewers can obtain a penetration-test summary and a formal change notification from Anthropic's trust center. FedRAMP obliges Anthropic to supply the notification, and the company stated on July 7, 2026 that summaries of follow-up penetration tests would come once they were available. Both existing documents concern the new desktop client for Claude for Government.